**How to enforce a strict length limit with Claude Opus 5.6 on the Claude API**

Start by deciding whether your limit is truly strict. Claude Opus 5.6 may overshoot a word or character count by a little, and if that is tolerable, no prompt change is called for. If it is not, put this text in the system prompt:

```text
When you're given a maximum word or character count, by the user or in these instructions, aim for about 70% of it, because your replies come out longer than you estimate. When you edit the user's own text or write a piece for a form or application, stay just under the limit instead. A limit given with one request covers only that reply, and one set for the whole conversation holds for later replies until the user asks for something longer. Go over a limit rather than leave out safety information.
```

With a 200-word maximum, the text tells Claude Opus 5.6 to aim for about 140 words in an ordinary reply, but for just under 200 when polishing the user's own draft. Anthropic's tests found nearly every reply inside the limit, most of them around 20 percent below it. Overruns remain possible, because the last sentence lets safety information take priority.

While the system prompt is open, check how else it pursues shortness. A leftover rule such as one that drops grammar for brevity should go if the writing is hard to follow; without such rules, Claude Opus 5.6 produced more natural, more readable prose in testing.

The shortest reply of all, a bare number, has its own risk. At the `low` or `medium` effort level, Claude Opus 5.6 occasionally skips steps and gets the figure wrong. A system prompt instruction to work the calculation out step by step first, in its thinking or with a tool, cut errors significantly for a very small rise in output tokens.